Nikolai, a network engineer, keeps a list of the hosts that the company's Claude Desktop apps are pointed at. He learns of new addresses only when a ticket arrives about a blocked connection.

The Compliance API feed at `GET /v1/compliance/activities` reports such changes. When an administrator creates or replaces the Claude Desktop deployment configuration, the `claude_desktop_deployment_configuration_updated` activity can include an `endpoint_changes` array. It covers the inference endpoint, identity provider endpoints, the telemetry collector, managed MCP servers, and banner links, both organization-wide and per group. Every endpoint setting the update added, changed or removed gets an entry with `setting`, `previous_host` and `host`:

```json
{
  "setting": "otlp.endpoint",
  "previous_host": "otel-old.example.com",
  "host": "otel.example.com"
}
```

On the configuration's first version, the array lists every endpoint setting the configuration states, which gives Nikolai a starting list to update from later versions.